Whether an Admin can review an organization's Claude Code activity depends on the plan. Enterprise plans admit Admins alongside Owners and Primary Owners, while Team plans admit only Owners and Primary Owners. Enterprise access also depends on the seat held: seat-based Enterprise plans call for a Premium seat, and usage-based Enterprise plans call for a Chat + Claude Code seat. These rules decide who can open Claude Code usage analytics.